The billing lead at a gym chain is about to turn on a setting that charges a member's card again automatically whenever a payment fails. His teammate in marketing wants to enable a similar setting that sends a message again when the first attempt doesn't go through. Both ask whether to review the settings now or after they are running.

For the skill `what-if-the-stress-tester-built-this`, the answer is now. Its description says to load it before enabling automatic payment retries, repeated sends or similar feedback loops. The timing follows from the skill's purpose, which is pre-launch review of changes that can repeat an irreversible action during an outage. The skill comes with "What If the Stress-Tester Built This", a plugin by Lex from SigmaStudioz in the Claude marketplace. The two teammates would load it first and leave both settings off until the review is done.